**Product specification: a live prototype builder on Claude Fable 5.2**

*Goal.* A user describes an app, watches Claude Fable 5.2 build it over many tool calls, and asks for changes. The model writes the code base, and the product wants it kept free of copy-and-paste duplication.

*Requirement 1: the activity feed.* This is an interactive product, the setting where frequent updates matter most. Claude Fable 5.2 writes progress updates between tool calls, saying what it found and what it will do next, and they arrive as `thinking` blocks. Requests set `display: "updates"` under `thinking`, which returns a short summary of each one. The option is in beta, so each request sends the `thinking-display-updates-2026-08-18` header. The feed renders every non-empty `thinking` block between tool calls.

*Support rule.* If a user reports long quiet stretches, or no opening statement before the first tool call, engineers first verify that the client is receiving these updates.

*Requirement 2: code ownership.* The system prompt includes:

```text
You are the owner and long-term maintainer of this codebase, and its design is up to you.
```

*Rationale.* In Anthropic's testing on small coding tasks, a prompt that was silent on ownership, or that presented the code as someone else's, left Claude Fable 5.2 inclined to add to the existing structure even when that meant duplicating code. With the sentence, it consolidated duplicates into a shared function in about 75 percent of runs, against under 10 percent without it.

*Accepted risk.* The same sentence led to changes nobody requested and, in some runs, changed how an existing feature behaves. The builder therefore shows the diff after each turn. The sentence is left out when a user imports their own code and wants it changed as little as possible.